**I work in payments operations and care less about the docs. Which tools in the Checkout.com plugin for Claude deal with payments?**

Four of the 12 tools listed for the Checkout.com MCP, the tool set offered through the Checkout.com plugin in the Claude marketplace, are payment tools. They share the prefix `payment-actions___`:

```
payment-actions___get_payment_actions
payment-actions___get_payment_details
payment-actions___list_entities
payment-actions___list_processing_channels
```

The marketplace listing says the MCP can look up payment details, payment history, entities and processing channels in your Production account, and that this access is read-only. The other eight tools start with `developer-documentation___` and form the documentation group.